# Which IP allowlist change am I looking at?

An organization's IP restrictions, its IP allowlist, produce three activity types in the Compliance API feed at `GET /v1/compliance/activities`: `org_ip_restriction_created`, `org_ip_restriction_updated` and `org_ip_restriction_deleted`. The updated type covers several kinds of change, and its optional fields tell them apart. Use the questions below on an `org_ip_restriction_updated` entry.

| Question | Field to check | Reading |
|---|---|---|
| Was the whole allowlist switched? | `ip_allowlist_enabled` | After the change the allowlist is on (true) or off (false). |
| Did the rule for the settings page change? | `ip_allowlist_console_enforced` | True means the allowlist also applies to the IP allowlist settings page. False means people who can change the allowlist may open that page from any address. |
| Was a single range involved? | `ip_range` | This is the range as it stands after the change. |
| Was the range itself edited? | `previous_ip_range` | This is the range before the change. |
| Was the range turned on or off? | `ip_range_active` | The range is now active (true) or saved but inactive (false). |

A field that does not concern the change is left out. `ip_allowlist_enabled` is missing when the allowlist was not turned on or off, and `ip_allowlist_console_enforced` is missing when that setting was not the subject. `ip_range` is missing when no individual range was changed, `previous_ip_range` appears only when the range itself was altered, and `ip_range_active` is missing when the range was not toggled.

Age is a second cause of absence for three of these fields. Activities recorded before `ip_allowlist_enabled`, `ip_allowlist_console_enforced` or `ip_range` was added do not have that field. On such an older entry, a missing field cannot show which kind of change took place.